**The application's job between Claude's tool call and its answer**

When Claude is asked through the Claude API to schedule a meeting with a tool the developer defined, the work of creating the event falls to the application. Claude's part is to produce a `tool_use` content block, a structured request containing the tool name and arguments. The developer's program reads it, performs the action (calling a calendar API, for instance), and returns the outcome to Claude. Anthropic's example tool `create_calendar_event` follows this division of labor.